**What can Claude Code do on a COBOL migration?**

Anthropic says Claude Code, its agentic coding tool, can automate the exploration and analysis phases, which consume most of the effort in COBOL modernization. The company lists four capabilities:

1. Mapping dependencies across thousands of lines of code.
2. Documenting workflows that nobody remembers.
3. Identifying risks that would take human analysts months to surface.
4. Giving teams the insights they need to make informed decisions.

All four concern understanding the existing system, which Anthropic identifies as the most expensive step in modernizing COBOL.